**Why didn't Claude Code ask before starting a subagent?**

*Claude spun up a subagent with no prompt at all, which made me nervous. Does that mean the subagent gets around my permission settings? How do I keep it from running shell commands?*

It doesn't get around them. The launch of a subagent doesn't itself prompt for permission, but Claude Code checks each of the subagent's own tool calls against your permission rules while it runs.

You have two ways to restrict what it can reach in the first place. One is to narrow the `tools` field in the subagent definition, and for your case that means leaving Bash off the list. The other is to add deny rules under `permissions.deny` in your settings.